An email-sorting agent depends on short-lived OAuth tokens. Its developer wrote a scheduled job that renews expired tokens, plus a log scraper that guesses when a renewal has broken.

Claude Managed Agents (beta) covers both jobs when the token is stored as an `mcp_oauth` credential, an OAuth login for an MCP server kept in the user's vault of credentials. The platform re-resolves vault credentials periodically, and for `mcp_oauth` credentials that step also refreshes the access token if it has expired.

When the credential cannot be refreshed, a `vault_credential.refresh_failed` webhook event is emitted. The triggers are an invalid refresh token or an irrecoverable error from the OAuth server. Subscribing to this webhook replaces the log scraper. To learn why a refresh failed, the handler can call `POST /v1/vaults/{vault_id}/credentials/{credential_id}/mcp_oauth_validate`.